Threshold compaction's built-in summarization prompt is a family of prompts, because the wording depends on the model. The feature is the beta `compact_20260112` edit of the Claude Messages API (header `compact-2026-01-12`), which replaces older context with a summary at a token threshold. Two things are common to all of the defaults: Claude is told to write the summary inside `<summary></summary>` tags, and Claude is told to include the information needed to continue the task in a future context window.